Acceptance criteria for an agent should be agreed in writing, with the teams who will sign off, before the build starts, according to Anthropic's forward deployed engineering (FDE) team. Specific quality targets are a starting point, to be adjusted after real experiments with real data, since what is achievable is often hard to know earlier. The targets are then locked before production testing. The FDE team describes the agreed bar as "a gate for go-live, not a ceiling," so improvement can continue once the agent is live.